**How to set up the Zoom plugin and find its Rivet material**

Suppose a developer is writing the server side of a Zoom integration in TypeScript and wants Claude's help. The partner-built Zoom plugin in Anthropic's `knowledge-work-plugins` GitHub repository covers this case through its `rivet-sdk` skill, which describes Rivet (the Zoom Rivet SDK) as a framework for building Zoom integrations on the server in JavaScript/TypeScript.

1. **Install the plugin.** Install the `partner-built/zoom-plugin` directory as a local Claude plugin. Its manifest is at `.claude-plugin/plugin.json`, and the bundled Zoom MCP connectors are defined in `.mcp.json`.

2. **Export tokens if the bundled MCP servers will be used.** Before using them, export bearer tokens for the Zoom surfaces that Claude should use:

```bash
export ZOOM_MCP_ACCESS_TOKEN="your_zoom_user_oauth_access_token"
export ZOOM_DOCS_MCP_ACCESS_TOKEN="your_zoom_docs_mcp_access_token"
export ZOOM_WHITEBOARD_MCP_ACCESS_TOKEN="your_zoom_user_oauth_access_token"
```

3. **Pick a slash workflow if the design is still open.** The plugin implements its slash workflows as skills under `skills/`. The `/start` workflow takes a Zoom app idea and routes it to the right product and build path, and `/setup-zoom-oauth` helps choose the auth model, scopes and redirect flow for a Zoom app.

4. **Open the Rivet documentation.** In `skills/rivet-sdk/`, the overview file `rivet-sdk.md` names `SKILL.md` as the starting point for full documentation and navigation.

5. **Follow a quick link.** The overview lists a Getting Started Pattern at `examples/getting-started-pattern.md`, a Multi-Client Pattern at `examples/multi-client-pattern.md` and Common Issues at `troubleshooting/common-issues.md`, among other documents.